An application security reviewer inherited a half-finished app on the CrowdStrike Falcon platform. Its permissions looked too broad, a deployment was failing, and its serverless functions needed to call Falcon's own APIs. He asked whether Claude could help with problems that run across the whole app.

The CrowdStrike Falcon Foundry plugin covers these cross-cutting concerns. Its security patterns address OAuth scope hardening and input validation, which speaks to the broad permissions. For the failing release, it offers systematic troubleshooting of deploy and manifest errors. For the function code, it provides correct patterns for calling Falcon platform APIs from serverless functions using CrowdStrike's gofalcon and FalconPy SDKs. With the plugin installed, each of his three problems falls within an area it handles.